Property order within array items matters in JSON outputs, the Claude structured outputs mode that returns schema-constrained JSON. If the last property of each item is long free text, such as a note, the array can stop after its first item. Make that property required, allow `null` if the input might lack it, and list a short required property after it.